Tracking who is in an embedded Zoom meeting means handling arrivals, departures and changes to a user's properties. Zoom's Component View (`ZoomMtgEmbedded`) reports each as an array of users rather than a single user, which is why the Zoom plugin's example for arrivals iterates with `payload.forEach` to print every `displayName`. Arrivals come through `user-added`, departures through `user-removed`, and property changes through `user-updated`, as the Component View skill in anthropics/knowledge-work-plugins lists them.

```javascript
client.on('user-removed', (payload) => {
  console.log('Users removed:', payload);
});

client.on('user-updated', (payload) => {
  console.log('Users updated:', payload);
});
```